**Q: I'm about to run the TRES balance validation skill for the first time. What does the report look like when it's done?**

A: The `tres-asset-balance-validation` skill in the TRES Finance plugin for Claude Code compares EVM wallet balances in TRES Finance against DeBank and renders the result as both an HTML file and a PDF. The report has five parts. Summary cards give the totals, and a filter bar, present in the HTML version only, narrows the view by status. Each validated wallet then gets its own card. A "Skipped wallets" list names the wallets that were not validated and gives the reason for each. Last comes a Notes & Caveats section covering sync lag, DeFi positions, native token aggregation, the price filter, and what Missing and Untracked mean.